A staff engineer, Dmitri, has a practical doubt about feeding company knowledge to coding agents. The information is spread over many tools, the tools sometimes disagree, and each tool already has its own access rules. He wants to know how a product would handle all three points. Unblocked, a plugin on the Claude marketplace, says it gives agents organizational understanding through three actions. First, it connects context scattered across code, messaging platforms, issue trackers, documentation, and product and production data. Second, it reconciles conflicts between sources. Third, it enforces "the permissions you already set in each tool." By Unblocked's account, then, the access rules applied are the ones that Dmitri's team has already configured in each connected tool.